At a craft brewery, staff type requests into a chat box, and Claude updates fermentation records in a desktop batch tracker. The developer's code treats the first item of every reply as an action. It crashes when that item turns out to be the sentence "I'll open the tank list."

With the computer use toolset (`computer_toolset_20260801`) declared on the Messages API, a model such as `claude-opus-5-6` first assesses whether acting on the desktop can help with the user's query. When it can, the response has `stop_reason: "tool_use"` and holds one or more member `tool_use` blocks, each naming an action such as `screenshot` or `left_click`. A `text` block may come before them:

```json
{
  "content": [
    { "type": "text", "text": "I'll open the tank list." },
    {
      "type": "tool_use",
      "id": "toolu_01WkoTUvSHDzTBu2xnGk8Ep8",
      "name": "screenshot",
      "toolset_name": "computer",
      "input": {}
    }
  ],
  "stop_reason": "tool_use"
}
```

Check `stop_reason`, then go through every `tool_use` block in `content`.